"Professor's flags for incoming student" is a heading in the `/semester-handoff` memo template of Anthropic's legal-clinic plugin. Its contents are added through professor review before the handoff memo goes to the incoming student. The next heading, "First-week priorities for incoming student", holds a numbered list with three kinds of item: a specific action, a deadline-driven task and a knowledge gap to close.